An odd result turns up when a developer budgets a car-manual Q&A service that reuses one long manual across requests: rereading the stored manual costs the same on a $4 model and an $8 model. He suspects a spreadsheet bug.

The numbers are right, because prompt caching prices a cache read as a share of the base input price, and the share depends on the model:

- 2.5% on Claude Fable 5.2, Fable 5.1, Mythos 5.2 and Mythos 5.1
- 5% on Claude Opus 5.6, Opus 5.5, Sonnet 5.6 and Sonnet 5.5
- 10% on other models

Claude Opus 5.5 gives 5% of $4, or $0.20 per million tokens. Claude Fable 5.2 gives 2.5% of $8, also $0.20. Claude Sonnet 5.6 comes to 5% of $2, or $0.10. His spreadsheet needs a percentage per model.